Session transcripts from Anthropic's Compliance API expose files, artifacts, and skills in specific places. File names and text file contents appear through tool-call inputs and outputs, in both local and remote sessions. Generated artifact content appears inside tool-call inputs. Skill content appears in remote (cloud) transcripts. In local transcripts, from users' machines, skill content appears when the client sends it as message content, and it is not distinguished from other user text.